Owen manages grant applications for a community theater and is building an agent to draft them. His problem is telling it when a draft is finished, and making sure it doesn't keep revising without limit.

A Claude Managed Agents Outcome defines what "done" looks like. It consists of a `description`, a rubric, a grader and an iteration bound set by `max_iterations`. Owen's standards for a finished draft go into the rubric, and `max_iterations` caps the number of iterations.

An Outcome is sent as an event of this type:

```
user.define_outcome
```

The launch-your-agent skill, a Claude Code skill that interviews a founder and launches the agent, derives the Outcome from the founder's answers about what done means and what evidence exists. It stores the result in three build-kit files: `outcome.md`, `first_prompt.txt` and `kickoff.json`.